Terms accepted, the admin of a veterinary-supply ordering assistant has been handed from Anthropic's portal to the Claude Console and wants proof that the organization is ready before pulling in the cloud team.

Step 2 of offering Enterprise Frontier Safeguards (EFS) on Claude Platform gives that proof. First, the admin selects the organization that carries customers' traffic, because that is the one being checked. Next comes the Programs page at platform.claude.com/settings/programs. A **Configure** button on **Enterprise Frontier Safeguards** shows that the organization has access to EFS.

No button isn't yet a problem: the admin waits a few minutes and reloads. If **Configure** remains missing after that, the admin checks the cases that need another step before continuing with setup.